When a shopper on a furniture store's chat moves from browsing to arranging delivery, the developer wants Claude to get new instructions and a scheduling tool. Updating the running conversation fails: the turn is refused.

The chat uses the SDK helper for message threads, a Claude API beta (header `message-threads-2026-08-12`) that keeps the conversation server-side. Once a thread has a response, its `system`, `tools`, and fixed fields can't be changed. Two routes lead to a thread with new values:

1. Take `thread.params`, the helper's fields plus the full conversation, and start a new thread from them with the change.
2. Call `thread.fork()` to copy the thread, then `thread.update(...)` on the fork before its first turn.

Those are the Python names. A fork carries the thinking blocks along. On a model with preserved thinking, a change to `system` or `tools` therefore calls for the params route, with the thinking blocks left out.